The checkout page of an online furniture shop slows down every weekend, and Amara, the backend developer, suspects a database query but has not had time to trace it. She asks whether an AI agent could do this kind of hunting.

Anthropic's guide "Scaling agentic coding across your organization" (insights as of August 2025) names performance optimization agents as one example of what teams can build on agentic coding platforms like the Claude Code SDK. It describes them as specialized agents that analyze application performance, identify bottlenecks, and implement optimizations.

Three specific tasks are given. The guide says such agents can monitor database query performance, suggest indexing strategies, or optimize algorithm implementations based on production metrics, which are measurements from the live system. For Amara's weekend slowdown, the first two fit most directly: watching how the queries perform and proposing indexes for them.